**Q: In Claude Design, Option+arrow nudged one shape by a pixel, but on another layer it swapped two items around. Why the difference?**

Holding Option (Alt on Windows) and pressing an arrow key moves the layer you're on inside an artboard, and the result depends on how that layer is placed.

A freely placed layer shifts one pixel per press, or 10 pixels when you add Shift. A layer that belongs to a row, column, or grid trades places with its neighbor instead. Up or Left puts it earlier in the order, and Down or Right puts it later.

Your second layer was part of a row, column, or grid. The editor also sends screen readers a short confirmation of the move.